`COMPOSE_PROJECT_NAME` is the variable to export when a self-hosted Claude Managed Agents stack has a custom project name and its database is being restored with Docker Compose. A companion variable, `COMPOSE_FILE`, applies to stacks with extra Compose files. Its value names every file, not only the extras, so `docker-compose.yml` and any `docker-compose.override.yml` belong in it too. For a stack with an added `docker-compose.egress.yml`:

```bash
export COMPOSE_FILE=docker-compose.yml:docker-compose.egress.yml
```